**File size limits for Claude API and claude.ai uploads (July 2024)**

The upload file size limit differed between the Claude API and claude.ai as of the evaluation recorded in the Claude Cookbook retrieval augmented generation (RAG) guide, published July 2, 2024. Uploads through the Claude API were limited to 5MB, while uploads on claude.ai were limited to 10MB. Both figures reflect what that evaluation reported at its publication date.